**Decision Guide: Starting a `/claim-chart` Run**

Four questions settle how to begin with the `/claim-chart` skill from the litigation-legal plugin in Anthropic's anthropics/claude-for-legal repository.

**Does the request fit the skill?** It does if you need a claim chart, element chart, proof chart, infringement or invalidity contention, or element-by-element mapping. Asking "what are we missing to prove [claim]" also qualifies.

**Which flags apply?** The accepted arguments are:

```
[--patent | --civil] [--infringement | --invalidity | --review] [--claim <n>] [--count <name>] [--target <slug>]
```

Choose `--patent` or `--civil`. If you give neither, the skill has Claude ask you which one you want.

**Are matter workspaces enabled?** The setting is `## Matter workspaces` in the practice-level CLAUDE.md.

- If `Enabled` is `✗`, the default for in-house users, practice-level context is used and the matter machinery stays invisible.
- If workspaces are enabled and a matter is active, that matter's `matter.md` is loaded.
- If they are enabled with no active matter, Claude is to ask: "Which matter is this for? Run `/litigation-legal:matter-workspace switch <slug>` or say `practice-level`."

Another matter's files are never to be read unless `Cross-matter context` is `on`.

**Where will the chart be saved?** An active matter sends output to `~/.claude/plugins/config/claude-for-legal/litigation-legal/matters/<matter-slug>/claim-charts/` and adds one line to `history.md`. With no active matter, the practice-level `claim-charts/` folder is used. In every case the run begins by loading your role, work-product header, decision posture and document storage from `~/.claude/plugins/config/claude-for-legal/litigation-legal/CLAUDE.md`.